Unlike the other two data categories in customer-owned storage, Safety Correspondence never holds prompts or responses. In the Enterprise Frontier Safeguards (EFS) beta it consists of Safety Cases, Safety Notices, and the Safety Case Responses that come from the customer. Reviewing the Safety Cases is the job of the customer's team. Prompt and response content belongs to the remaining categories, Sealed Safety Data and Transcripts.